**Control run of the egress check script on a Linux VM**

The control run is the first of two runs of `egress-check.sh`, the script that verifies the runner egress rule for Claude Code's self-hosted Agent Proxy (public beta). It has to happen outside the rule. On a throwaway Linux VM built from the runner image, you get outside the rule by running the script as root, because the runner egress rule lets root through. Leave the outbound rules of any firewall outside the VM switched off for that VM, so that only the egress rule can block traffic.